Zero data retention (ZDR) does not cover outcomes in Claude Managed Agents, the beta feature that gives a session a target result to iterate toward. One exception exists: self-hosted Managed Agents under Legacy ZDR. The sessions in which outcomes run are stateful resources, and a session's transcript persists until you delete it.